**The Voyage AI Python examples I've seen create a client with no arguments. Where is the API key coming from, and can I pass it myself?**

It comes from the environment. In the `voyageai` Python library, calling `voyageai.Client()` with no arguments automatically uses whatever is stored in `VOYAGE_API_KEY`. You set that in your shell:

```bash
export VOYAGE_API_KEY="<your model API key>"
```

You can also hand the key over directly through the `api_key` argument. These are the two alternatives:

```python
import voyageai

# Option 1: key taken from VOYAGE_API_KEY
vo = voyageai.Client()

# Option 2: key supplied explicitly
vo = voyageai.Client(api_key="<your model API key>")
```

If the key is a model API key created in MongoDB Atlas, make sure the installed package is version 0.3.7 or later.